**Design note: credentials for one product that calls Claude from four places**

A team with a Claude Console organization is building an iOS app, a CI pipeline, a small backend and a batch job that reaches Claude through Amazon Bedrock. The credential is picked per component, according to where that component runs.

*iOS app.* The app uses App Attest, the method meant for iOS and macOS apps. Its reach is Messages and token counting within a single workspace, so the app's direct calls are planned around those two.

*CI pipeline.* The CI system has an identity provider, a service that hands a workload a signed token stating what it is. That makes Workload Identity Federation the fit. The pipeline's calls are made as a service account, which is a named, non-human identity in the organization, and they are confined to one workspace.

*Backend.* The host offers no identity provider, so this component gets a Developer API key. Such a key can cover one workspace or several.

*Batch job.* Code that calls Claude on a cloud platform authenticates with that platform's own credentials. This holds for Amazon Bedrock, and equally for Claude Platform on AWS, Claude Models on Google Cloud and Claude in Microsoft Foundry.

Bedrock has two offerings, and the job must target one:

- Claude in Amazon Bedrock (`bedrock-mantle`) serves the Messages API at `/anthropic/v1/messages`.
- Claude on Amazon Bedrock (`bedrock-runtime`) serves the `InvokeModel` and `Converse` APIs, plus SDK clients such as `AnthropicBedrock`.

The job is already written against `Converse`, so the team chooses `bedrock-runtime`.